**Q: Our MCP working group wants to run things a bit differently from the other groups. Can we just write our own procedures into our charter?**

A charter won't let you depart from the shared rules. The Model Context Protocol (MCP) project has one set of operating rules that every working group and every interest group follows. They were adopted by SEP-2149, which is a Specification Enhancement Proposal (SEP). A group's charter cannot override them, so any charter wording that contradicts those rules does not change what applies to your group. If you think a rule itself should be different, the route is a Process SEP, which is what changing the operating rules requires.